**Validating a Python transcript store with pytest**

A Python adapter that keeps Claude Agent SDK transcripts in external storage (a `SessionStore`) can be checked from an ordinary pytest file once `pip install pytest` has been run. The test is async and carries the `@pytest.mark.anyio` marker. Each contract in the suite gets its own new store, so what you hand over is a callable that takes no arguments. The function that receives it is `run_session_store_conformance` from `claude_agent_sdk.testing`:

```python
import pytest
from claude_agent_sdk.testing import run_session_store_conformance


@pytest.mark.anyio
async def test_my_store_conformance():
    # MyRedisStore: your adapter, with a no-argument constructor
    await run_session_store_conformance(MyRedisStore)
```